**Post-incident review: a cost forecast that missed after moving to Claude Haiku 5.5**

*What happened.* A team moved its transcript-tagging job from Claude Haiku 4.5 to Claude Haiku 5.5 and forecast about $0.0095 per request. The real figure was close to $0.06.

*How the forecast was built.* Old logs showed prompts of about 85,000 tokens. The team multiplied that count by $0.10 per million input tokens and added 2,000 output tokens at $0.50 per million.

*First error: stale token counts.* A tokenizer is the component that splits text into the tokens a model counts and bills. Claude Haiku 5.5 shares the newer tokenizer of Claude 4.7 and later models, and identical text comes to approximately 30 percent more tokens than it did on Claude Haiku 4.5. The 85,000-token transcripts became roughly 110,500 tokens.

*Second error: the wrong price tier.* The headline "from $0.10 / $0.50" covers only prompts up to 100,000 tokens. Longer prompts pay five times as much on every line:

| Per million tokens | Prompt up to 100,000 tokens | Prompt over 100,000 tokens |
| :-- | :-- | :-- |
| Input | $0.10 | $0.50 |
| Output | $0.50 | $2.50 |
| 5-minute cache write | $0.125 | $0.625 |
| 1-hour cache write | $0.20 | $1 |
| Cache read | $0.01 | $0.05 |

*Corrected arithmetic.* At the higher tier, 110,500 input tokens cost about $0.055 and 2,000 output tokens cost $0.005.

*Actions.* The team now measures prompts in Claude Haiku 5.5 tokens, splits transcripts so that each prompt stays at or below 100,000 tokens, and keeps both price columns in its forecasting sheet.